Kwame's monitoring script for a market research tool raised an alarm: a response reported more output tokens than the cap he had set. He assumed a bug and started drafting a support ticket.

The numbers are consistent with how the beta Claude Messages API (`POST /v1/messages`) works. The `max_tokens` limit applies to each call to the requested model, not to the request as a whole. A request that uses server tools, meaning tools on the server side, can call the model more than once. As a result, `usage.output_tokens` in the response can be larger than `max_tokens`.

His requests did use server tools, so the alarm was a false positive. The fix is to drop the check that `usage.output_tokens` never exceeds `max_tokens` for those requests, and to read `usage.output_tokens` directly when tracking how much output was produced.